An `MFG_*` variable that is set comes with handling rules in the Claude for Manufacturing plugin. Skills are told to check it by name without printing it. If the plant profile also holds a value for that rate, the value is not to be used or printed anywhere, the internal cost sheet included. The skill mentions only that it exists: "labor rate from `MFG_LABOR_RATE`; the plant profile also holds one". The plugin's reason is that two numbers for one rate on the same sheet invite someone to pick the other.